`voice-profile.md` in Anthropic's Small Business plugin names ten traits to extract from an owner's writing:

- Greeting, in its exact form
- Sign-off, exact, including full name or first name only
- Sentence length: the average, and whether sentences run long or clipped
- Contractions: "I'll" or "I will"
- Exclamation marks and their frequency
- Directness: the ask in line 2 or line 6
- Product language: what the owner calls their own service
- Regionalisms: local phrasing and trade slang
- Formality: first names immediately, titles or neither
- Never-dos: words and structures absent from every sample